**Questions before building a first Claude plugin**

*What is a plugin, and which plans have it?*
It is a group of files that can teach Claude how to do a specific job. Plugins are available on every paid plan: Pro, Max, Ultra, Team and Enterprise.

*Must every team build its own?*
No. Anthropic publishes pre-built plugins for common roles, including Sales, Finance and Legal, and a company can customize them with its own context. Starting from scratch makes sense when customizing still leaves the workflow uncovered, when the team wants its institutional knowledge packaged as one shared playbook, or when Claude must coordinate a particular set of data sources, criteria and deliverable.

*Where does the build begin?*
The path is Customize > Plugins > Add > Create with Claude. It opens a conversation with a request already filled in, where you describe the plugin you want.

*How detailed must the first message be?*
A single sentence, such as "I need a plugin for our customer success team", gets things going. Claude follows up with questions on the workflow, the tools, the standards and the handling of edge cases.

*What should be shared during the build?*
Knowledge, judgment calls and repeatable tasks, which turn into skills (the knowledge and workflows Claude applies), and data sources, which turn into connectors (links to tools). Claude maps existing documents and sample deliverables to the relevant parts. From an example that is uploaded or stored in a connected drive, it picks up structure, emphasis and formatting directly.

*How does the plugin reach the account?*
Once finished, it appears as a file card, and selecting Save plugin adds it to the account.